Millions of visitors come to Anthropic.com each month looking to learn about using AI, according to Anthropic. The company called that "a tremendous responsibility" and said a dedicated team of its educators produces materials on how to use AI "safely, effectively, and with intention." Both statements appear in the post of August 20, 2026 in which Anthropic introduced Claude Academy.